**Licenses of what a playground entry depends on**

A dependency whose license is not permissive has to be flagged in the pull request that adds an entry to Anthropic DevRel's claude-code-playground repository. Every runtime or build dependency gets its own row with four columns: Name, Version, License (SPDX) and Source. Licenses are written as SPDX identifiers, labels like ISC, BSD-3-Clause, Apache-2.0 or MIT. If the entry depends on nothing, the author puts "None". These rules govern the Dependencies table of the entry template, `_template/README.md`.